**Deciding at startup which hooks a mod needs**

Amara writes a mod, an extension for Claude Code that registers hooks on session events with `on()`. Which hooks she needs depends on an answer from her team's internal service. Her workaround registers everything up front and has each hook check whether it should act.

Claude Code 2.1.335 (December 3, 2026) added support for mods calling `on()` inside their `session.start` hook, so hooks can be registered based on a fetch or an MCP call. Amara can make the request within `session.start`, read the result, and call `on()` only for the hooks that apply.

She also wants her mod to record how work gets stopped. The same release added two fields to the `session.stop` mod event: `source` and `via`, which say who sent the Stop and how it arrived.